**I'm watching the session event stream for `span.model_request_end` to log usage per model call, but my workers' requests never show up. Is this a bug?**

That is expected behavior in the Managed Agents beta API. The session-level event feed carries `span.model_request_end` events only for the primary thread, which in a multi-agent team is the orchestrator's. Workers appear on that feed as delegation traffic, through events like `session.thread_created`, `agent.thread_message_sent` and `agent.thread_message_received`.

Per-request detail for a worker lives in that worker thread's own event feed, so read it there. If totals per worker are enough, you can skip events altogether: list the threads with `client.beta.sessions.threads.list` in the Python SDK and read each thread's cumulative `usage`.